# Questions about pushes and Code Review on GitHub

Code Review is a managed service that a Claude organization enables per repository so that Claude reviews pull requests there.

**Will pushing a commit start a review?**
It will in a repository set to **After every push**, or on a pull request subscribed to push-triggered reviews through `@claude review always`. Even then, Code Review can keep its earlier result when the pull request still adds and removes the same lines.

**My repository is set to Once after PR creation. When do reviews start there?**
They start when you open or reopen the pull request or mark a draft ready for review. Those events also start reviews under **After every push**.

**I commented `@claude review`, pushed, and got no second review. It used to work.**
Before a July 2026 update, that comment subscribed the pull request to reviews on pushes. Use `@claude review always` for that behavior.

**I commented `@claude review stop`, yet every push is still reviewed.**
Check whether the repository is set to **After every push**. In that mode the command doesn't halt reviews on pushes. Converting the pull request to a draft stops them, and marking it ready for review again starts a review.

**Can a bot comment `@claude review` after each push for me?**
No. Bot comments don't start reviews. The commenter must be a person with write, maintain or admin permission on the repository, and Claude checks this with GitHub for each person who comments.

**Can I add the command to my review summary or to a comment I already posted?**
Neither counts, and an inline comment on a diff line doesn't either. Post a new top-level comment while the pull request is open.